An online travel agency has several teams calling Claude, organized into separate workspaces. The platform engineer wants traces sent to the company's monitoring system, starting with the booking assistant's workspace and adding the others later.

OpenTelemetry API tracing on Claude Platform matches that plan. It is one of the platform's two forms of OpenTelemetry tracing, alongside SDK tracing, and it is set up by adding a destination for the telemetry and selecting workspaces for it.

The engineer has two ways to add the destination. One is the Admin API, Claude Platform's API for organization management, which suits a scripted setup. The other is the Console. Workspace selection is what lets her choose the booking assistant's workspace. The steps appear at `https://platform.claude.com/docs/en/manage-claude/opentelemetry/api.md`.